**PHP: running code just before each refusal retry**

To see which Claude message was refused and which fallback entry comes next, PHP code can register a callback that fires before every retry. It's given three things: the refused message, the entry, and the entry's index in the list. Nothing is registered by default. The callback is `onFallback`, an option of the beta `RefusalFallbackMiddleware`, which accepts state through its constructor's `state` or through the `fallbackState` request option:

```php
$fallbackState = new BetaFallbackState();
```